**Q: After we shortened our search tool's output, our Claude agent started re-running searches and some answers miss details. The only change: duplicates now read "already shown above." Related?**

Very likely. Swapping a repeated passage for a pointer is a known pitfall in Claude API agents, and both symptoms match it: the model may search again, or it may drop facts it needed. Extra searches add tokens back, and missing facts cost quality. Remove the pointers and restructure the result instead. Each passage should appear once, tagged with the queries that returned it and carrying the label the model cites it by. Don't rewrite results from earlier turns while fixing this. If repeats were only a small share of your input tokens, going back to the original format is reasonable.